Before opening a ticket with her company's AWS administrators, Lena, a DevOps engineer, wants a complete list of what to request so that GitLab pipelines can reach Claude models through the company's AWS account. Last time, a half-complete request cost her a week.

What she is setting up is Claude Code GitLab CI/CD (beta, maintained by GitLab) on Amazon Bedrock. On the AWS side it has three prerequisites:

1. An AWS account with Amazon Bedrock access to the Claude models she wants to use.
2. GitLab configured as an OIDC identity provider in AWS IAM, which lets jobs trade their GitLab-issued token for temporary credentials.
3. An IAM role that has Amazon Bedrock permissions and a trust policy restricted to her GitLab project and refs.

In GitLab, she then adds the CI/CD variables `AWS_ROLE_TO_ASSUME` (the role's ARN) and `AWS_REGION` (the Amazon Bedrock region).